A consultant named Rafael supports two clients who are testing the Claude Office add-in, one on a MacBook and one on a Windows laptop. Each has a manifest file on disk and wants Office to load it locally, and Rafael needs the command for each machine.

Anthropic's claude-for-msft-365-install plugin includes a helper script per platform for sideloading, which means pointing Office at a local manifest instead of deploying through Admin Center.

```bash
# macOS
./scripts/sideload-addin.sh ~/path/to/manifest.xml
```

```powershell
# Windows
.\scripts\sideload-addin.ps1 C:\path\to\manifest.xml
```

Each script takes the manifest path and reads the add-in's `<Id>` from the file, so Rafael doesn't have to type the identifier. The scripts then install the add-in the right way for the platform through direct file or registry writes. They do not use `office-addin-dev-settings`.